**Suppose I add two tools and drop one while handling a single message in the Anthropic Go SDK's tool runner. Does Claude get three separate notices, and where do they land?**

Claude gets one. All changes made with `AddTools`, `AddToolParams`, `RemoveTools` or `RemoveToolsByNames` while you handle one message go out together, in the order you made them, as a single system message placed right after that turn's tool results. If you make them before the first request, that system message follows your first message.

Changes made after the final message are never sent. They also wait one request after a `pause_turn` message, and they wait when the runner starts by resuming a stopped turn. These methods need the `inline-tools-2026-09-15` beta, which you pass in `Betas` yourself.